Aisha, an HR generalist, watches Claude finish her plugin and notices that it builds the archive in a temporary folder instead of where the deliverable belongs. She asks why there is an extra step.

The create-cowork-plugin skill in Anthropic's knowledge-work-plugins repository says always to create the zip in `/tmp/` first and then copy it over, because writing directly to the outputs folder may fail due to permissions. The finished plugin is a zip archive with the `.plugin` extension, made like this:

```bash
cd /path/to/plugin-dir && zip -r /tmp/plugin-name.plugin . -x "*.DS_Store" && cp /tmp/plugin-name.plugin /path/to/outputs/plugin-name.plugin
```

The command enters the plugin directory, zips its contents while excluding `.DS_Store` files, and copies the result to the outputs folder.